An engineer at a ticket-resale marketplace uses Claude through AWS to write event listings. Traffic spikes hit a request ceiling, and she cannot tell whether AWS or Anthropic controls that ceiling.

The answer depends on which offering the company uses, because the offerings differ in who operates the stack. On Claude Platform on AWS, Anthropic runs inference, acts as the inference data processor, and manages rate limits and quotas. On Amazon Bedrock, AWS does all three, and this holds for both Bedrock endpoints, `bedrock-mantle` and `bedrock-runtime`.

She can identify the offering from the base URL in her configuration. A host of the form `aws-external-anthropic.{region}.api.aws` means Claude Platform on AWS, so Anthropic manages her limits. A host of `bedrock-mantle.{region}.api.aws` or `bedrock-runtime.{region}.amazonaws.com` means Amazon Bedrock, so AWS manages them.